**Which checks does the Prior Auth Review sample skill run?**

*Reviewer here. What lookups does Claude's prior auth sample skill cover?*

The initial checks performed by the Prior Auth Review sample skill for Claude include these four:

- NPI Physician Registry
- ICD-10 Lookup
- CMS Coverage Database
- CPT Codes

The skill performs them after digesting the documentation in the prior authorization request packet. All of them are initial checks, and a human reviewer is expected to verify the results. If your team's process differs, the skill is a sample that you can review and edit to fit your workflow before you upload it to Claude.